**`/workflow-authoring` and `/reload-skills` for editing saved workflows**

`/workflow-authoring` is a bundled skill in Claude Code v2.1.248 or later that loads the script-writing reference Claude works from. Run it before changing a saved dynamic workflow (a script that orchestrates subagents), whether you edit the `.js` file yourself or ask Claude to make the change. After the edit, `/reload-skills` re-reads the workflow directories. You can then run `/<name>` again, where `<name>` is the workflow's name, to use the new version in the current session.